In an agent system where a main model hands many small jobs to sub-agents, each sub-agent call should return quickly and cost little. The same holds for a router that sorts incoming requests, a classifier, or an extraction step run at high volume. Anthropic's fast, low-cost model for such latency-sensitive work is Claude Haiku 5.5, the current Haiku, which follows Claude Haiku 4.5.